File IDs in the Claude Files API are not safe to take as input from end users or any other untrusted source. Files are accessible workspace-wide, so a `file_id` supplied by a user would let that person read content that a different user uploaded. The application should hold file IDs on the server and maintain its own mapping of which files belong to which user.